**Q: 400 errors after upgrading Claude models, thinking enabled. What do I check?**

Look at two things. First, see whether the request still carries `budget_tokens` (`budgetTokens` in the Java and PHP SDKs, `BudgetTokens` in C# and Go). Claude 4.7 and later models return a 400 error for it, and the fix is adaptive thinking with effort controlling depth. Second, see whether your code alters history. On models with preserved thinking, editing earlier messages, rebuilding the system prompt or tools, or summarizing earlier turns in place invalidates every later thinking block, and the request can then get a 400. For that case, append assistant turns exactly as the Claude API returned them, and use mid-conversation system messages and server-side context management.